Being asked to confirm an MCP (Model Context Protocol) server sign-in while Claude Code is in auto mode or bypass mode is expected behavior. Version 2.1.323, released November 12, 2026, added that confirmation to the tool Claude calls to complete the sign-in, and neither mode skips it. When no person can be asked, as in `dontAsk` mode, the route to take instead is `/mcp`.